Claude Code mods, plugins that change how Claude Code looks and behaves, are on by default. In the terminal they need Claude Code v2.1.287 or later, and this shell command shows your version:

```bash
claude --version
```

The Claude Desktop app includes its own copy of Claude Code, and mods work there from v2.1.286. To check that copy, enter `/status` in a local session in the Code tab and read the **Claude Code** row. If either version is older, update Claude Code or the Desktop app.